# Decision guide: how long will this session transcript be available?

Claude Enterprise organizations read session transcripts through two Compliance API endpoint families: local (sessions on users' machines) and remote (sessions in the cloud, Claude Tag sessions, and sessions in the new projects experience). Both families are read-only, so neither can delete a session. To judge a transcript's lifetime, find the case that matches.

**Is it a local session?** A time limit applies:

* With HIPAA readiness enabled for the organization, the period is 30 days.
* With a finite custom conversation retention period set, that period is used.
* By default, the transcript is kept for 6 years.

**Is it a remote session, such as Cowork in the cloud?** No default retention period exists. Look at what the session is attached to:

* A cloud session that Claude started from a chat goes when the chat goes, including when your custom conversation retention period deletes the chat.
* A session started by a scheduled task's run is deleted when the task is deleted.
* In the new projects experience, a user who deletes a project also deletes the sessions of its conversation and threads. Deleting the project through the Compliance API removes its remote sessions too.

**Is it a Claude Tag session?** These also have no default period. Four events delete them: removing the channel from Claude Tag (apart from what a channel removal leaves), deleting the channel in Slack, disconnecting the Slack workspace or Enterprise Grid, and uninstalling the Slack app from a workspace. Removing the organization-wide installation from an Enterprise Grid leaves them in place. Export what you must keep before removing a channel or disconnecting a workspace.

After a remote session is deleted, the remote endpoints stop returning it, and the Compliance API offers no way to recover its transcript.